**A while back we baked our forward proxy's CA into the MCP tunnel images. Can we keep those custom images when we upgrade?**

Those images need rebuilding. When a forward proxy's CA (certificate authority) has been added to the images of a Claude Enterprise MCP tunnel, an upgrade includes rebuilding them on the new release and pinning the new digests. Do this after the release passes signature verification and before you prepare the Helm or Docker Compose change. The preparation step accepts only digests that you verified or built, so your rebuilt digests count. With Docker Compose, keep the rebuilt images you just pinned when you update `.env`.